Printing `err` is all that a junior developer's Go tool does when a subtitle-polishing request to the Claude API fails, and she wants the HTTP number as a value that her code can test. The plain `error` returned by `client.Messages.New` has to be unwrapped first. In the Claude API Go SDK that takes three steps: declare a variable of type `*anthropic.Error`, hand its address to `errors.As`, and read the status only when the call returns true.

```go
_, err := client.Messages.New(ctx, params)
if err != nil {
    var apierr *anthropic.Error
    if errors.As(err, &apierr) {
        fmt.Println(apierr.StatusCode)
    }
}
```

The ampersand matters: the second argument is `&apierr`. A true result means the API sent a non-2xx response. A false result means a transport-level error, so there is no `apierr.StatusCode` to read.